Controlling who has access and what privileges each user holds doesn't require Premium seats on the Claude Team plan; Standard seats already include it. Setting access levels is handled by role-based permissioning. Streamlined authentication and organization-wide access management come from Just-in-Time (JIT) provisioning, while stronger authentication security comes from Single Sign-On (SSO) and Domain Capture. Access and billing are managed from one place through the plan's admin tools and billing management.